**`POST /v1/skills/{skill_id}/versions`**

Create Skill Version is the Claude API endpoint at `POST /v1/skills/{skill_id}/versions`. It takes files uploaded as form data and creates a new version of a skill that already exists. The `{skill_id}` segment of the path identifies which skill receives the version. A successful call answers with HTTP 200 and a `SkillVersion` object whose `type` is `"skill_version"`.